**Which API paths does the Managed Agents data-handling status actually cover? Just sessions, I presume, since that's where transcripts live.**

It covers more than sessions. The data-handling status for Claude Managed Agents (beta) applies to three endpoints:

- `/v1/agents`
- `/v1/sessions`
- `/v1/environments`

For these endpoints, Managed Agents is not eligible for HIPAA, a status that holds across all of its sub-features, scheduled deployments included. It is also not eligible for zero data retention (ZDR), with a single exception for self-hosted Managed Agents under Legacy ZDR. On the transcript point, sessions are stateful resources, and their transcripts persist until you delete them.